Customers of an online garden shop start seeing odd XML tags in the replies of its support bot. The bot runs on Claude Sonnet 5.5 with `thinking: {"type": "between_tools"}`, the Claude API setting that runs the model without up-front thinking. Looking through the system prompt, the developer finds a line he wrote long ago to speed things up:

```text
Do not think. Reply immediately.
```

That line is a likely contributor. With `between_tools`, instructions telling Claude Sonnet 5.5 not to think raise the chance that it writes internal XML tags into the output users see.

The fix is to delete the line, along with any similar instruction elsewhere in his prompts. Skipping up-front thinking is already handled by the request parameter, as `between_tools` is the lowest thinking setting the model has. He keeps effort at `high` or below, where `between_tools` is accepted.